A Python worker for a used-camera marketplace writes listing titles. The same container ships to an American cluster and a European one, and the developer has been hand-editing hostnames to keep each cluster's Claude calls nearby.

The Anthropic Python SDK removes the hostname edits. For Claude Models on Google Cloud (Google managed), install it with `pip install -U "anthropic[vertex]"` and create an `AnthropicVertex` client whose `region` names a multi-region endpoint, one that sends requests to any region inside a broad geography:

```python
from anthropic import AnthropicVertex

# American cluster
client = AnthropicVertex(project_id="MY_PROJECT_ID", region="us")

# European cluster
client = AnthropicVertex(project_id="MY_PROJECT_ID", region="eu")
```

`"us"` covers United States regions and `"eu"` covers European Union regions. The client authenticates with Application Default Credentials, which may require running `gcloud auth application-default login`. On Claude 4.5 and later models, both values cost 10 percent more than `"global"`.